A newsroom fact-checking product splits each article among subagents in one session. When a subagent finishes its part, the app marks it "put away" in a home-made database column, and the developer would like to record that on the platform.

Claude Managed Agents (beta) has an archive operation at exactly that level. Each subagent in a multiagent session has a session thread, its own event stream, and ArchiveThread archives one thread, addressed by its session ID and thread ID:

```
POST /v1/sessions/{session_id}/threads/{thread_id}/archive
anthropic-beta: managed-agents-2026-04-01
```

This is a different endpoint from ArchiveSession, `POST /v1/sessions/{session_id}/archive`, which targets the session. From Python or TypeScript, call `client.beta.sessions.threads.archive`; from Go, `client.Beta.Sessions.Threads.Archive`. The SDKs attach the beta header to session calls automatically, while raw requests must include it along with `anthropic-version` and an API key.